**Our shared request builder decorates every tool with the same extras. What must I strip before adding browser use?**

The browser use tool (`browser_toolset_20260801`) is a client toolset: an Anthropic-defined group of tools that your application executes. Client toolsets don't support four things a builder might add. On the entry, remove `strict: true`, `input_examples`, and any code execution caller listed in `allowed_callers`. On the request, remove the `fine-grained-tool-streaming-2025-05-14` beta header.

Any one of them makes the Claude API return `invalid_request_error` before Claude runs. The header is easy to miss because it sits on the request and not in `tools`. You can still stream without it, and each member tool's `input` then arrives as one complete `input_json_delta`.